**Is claude-code-action a community project, or does Anthropic look after it?**

Anthropic maintains it. The GitHub repository anthropics/claude-code-action holds Claude Code Action, a general-purpose Claude Code action for GitHub pull requests and issues that can answer questions and implement code changes. Its security policy, the file SECURITY.md, puts it in one sentence: "This repository is maintained by Anthropic." The same file asks that validated vulnerabilities be reported through Anthropic's security program, which is managed on HackerOne.